# Design note: local or cloud for a 9am code review in Claude Code

**Goal.** Have Claude review new commits each morning at 9am.

**Option 1: a local scheduled task in the Claude Code Desktop app.** It runs on the developer's laptop with direct access to local files and tools. Its weakness is that it depends on the machine: the desktop app must be running and the computer awake, or the scheduled run is skipped. Idle-sleep can be prevented with **Keep computer awake** (in **Settings > Desktop app** or **Settings > This computer > System**), though a closed lid puts the laptop to sleep regardless.

A skipped run may also arrive late. Desktop starts one catch-up run for the most recently missed time of the past seven days when the computer wakes or the app starts, so a laptop asleep all day might perform the 9am review at 11pm.

**Option 2: a cloud scheduled task.** This is the right choice when work has to happen with the computer off. It is also the one to create when an API call or a GitHub event should start the run. It works from a fresh clone and has no access to local files.

**Decision.** The review has to read files that exist only on the laptop, so the local task wins. Because timing matters, the guardrail goes into the task's prompt:

```
Only review today's commits. If it's after 5pm, skip the review
and post a summary of what was missed.
```

**Revisit when.** If the review must run during days when the laptop is off, or should begin on a GitHub event, replace it with a cloud scheduled task.